After compacting a Claude conversation a second time, an application holds two summary blocks, and sending both earns a 400: only the newest `compaction` block belongs in the request. On-demand compaction (beta header `compact-2026-09-04`) also answers 400 if the final `assistant` turn has a tool call still awaiting its result; supply the tool results, then ask for the summary. On a model with preserved thinking, a thinking block in the compaction request can fail the prefix check. Handle that in code and compact afterward; its message reads `bound to a different conversation`.